**My team lead thinks an intermediate plan file in our Agent Skill is just overhead. What's the case for keeping it?**

A plan file that a script validates before execution is called a verifiable intermediate output, and it pays off in four ways.

First, timing: validation finds problems before any change is applied. Second, objectivity: the plan is machine-verifiable, so a script provides the verification. Third, reversibility: Claude can iterate on the plan without touching the original files. Fourth, debugging: error messages point to specific problems.

In a PDF form-filling Skill, for example, the plan lives in `changes.json`, and Claude can rework that file while the PDF stays as it was. The pattern is meant for batch operations, destructive changes, complex validation rules and high-stakes operations.